**What Claude's `<thinking>` text covered before calling `wolfram_alpha`**

The `<thinking>` text that preceded each `wolfram_alpha` call addressed two points in the example runs of the Claude Cookbook Wolfram Alpha recipe (April 3, 2024; Python `anthropic` SDK; model set to `claude-haiku-5-5`). One was why this custom Wolfram Alpha query tool suited the question: the square root request was a mathematical calculation, and the Earth–Mars request needed scientific data. The other was whether `search_query`, the tool's single required parameter, could be filled from the user's request. In both runs Claude concluded that it could and made the call.